**One invite, followed from creation to its end state (Claude Enterprise, Admin API)**

In a Claude Enterprise (claude.ai) organization, an invite is an object with its own ID and state. It comes into being through `POST /v1/organizations/invites`, which takes an `email` and a `role` of `user` or `managed`, sends the invitation email and returns the object. The server picks `expires_at`. An organization whose identity provider provisions users automatically (JIT or SCIM) cannot create invites through the API.

A fresh invite looks like this:

```json
{
  "type": "invite",
  "id": "invite_01QrStUvWxYzAbCdEfGhIj",
  "email": "newhire@example.com",
  "role": "managed",
  "invited_at": "2026-07-06T16:20:11Z",
  "expires_at": "2026-07-27T16:20:11Z",
  "accepted_at": null,
  "status": "pending",
  "rbac_group_ids": ["rbac_group_01UvWxYzAbCdEfGhIjKlMn"]
}
```

**Pending.** The person has not yet responded. This is the one state in which `DELETE /v1/organizations/invites/{invite_id}` works. The call needs `write:members`, and it deactivates the link in the email.

**Accepted.** The person joins, and any groups named in the optional `rbac_group_ids` list are assigned at that moment. Sending a non-empty list required the `write:rbac_groups` scope at creation time. A withdrawal now returns 400, and the way to undo it is to remove the member.

**Expired.** Withdrawing the invite returns 400 here as well.

Two read calls show where an invite stands, and both need `read:members`. `GET /v1/organizations/invites/{invite_id}` returns a single invite. `GET /v1/organizations/invites` returns invites in all three states, with the most recent at the top, and `statuses[]` restricts the states. The parameter is given once for each state wanted:

```
GET /v1/organizations/invites?statuses[]=accepted&statuses[]=expired
```